Two weeks into a pilot, a developer at a commercial greenhouse company notices that one digit was transposed when she first linked Claude Enterprise to the MCP server that reports irrigation schedules. The wrong identifier is still recorded, and she wonders whether the mistake is permanent.

It is not. The link is an MCP tunnel in Claude Enterprise, run by a tunnel stack whose parts include the tunnel client (`tunnel-client`), the stack's proxy (`mcp-proxy`), and the setup component (`setup`). When setup has stored a wrong domain or a wrong ID, that value can be corrected afterward. She should identify which of the two is wrong and then follow Anthropic's procedure for correcting a domain or ID that setup stored. That procedure is listed separately from the setup repairs, which cover running setup again and revoking an unused CA (certificate authority).